**When my invoice-extraction app on the Claude API fails an eval case, all I see is "fail." What else could the runner note so I can tell failures apart?**

Three per-case metrics help here, and the runner (the script that runs your app on each input) can record them alongside the quality grade:

1. Whether the model refused.
2. Whether it hit `max_tokens`.
3. Format adherence, meaning whether the output followed the expected format.

The third applies only when the app produces structured output, which an extraction app usually does. With those recorded, a refusal, a response that reached the token limit and a malformed result no longer look the same as a wrong value. `/claude-api build-eval` offers all three in its menu of side-channel metrics, and the ones you select become columns in the report's full viewer.